# Availability of Message Batch results

Message Batch results, the outputs of Messages requests processed by Claude's Message Batches API, are available for 29 days. The period is counted from the creation of the batch. Once the 29 days have passed, the batch itself can still be viewed, but its results are no longer available for download.